Employees at a manufacturing plant complain that the leave rules read like a lease and nobody can tell how to request a day off. Their employment counsel wants a rewrite in plain words. The `policy-drafting` skill in Anthropic's employment-legal plugin (anthropics/claude-for-legal) has Claude write one core policy that applies everywhere and that employees can understand without a lawyer. It has five parts. Purpose is one sentence on why the policy exists. Scope says who it applies to. The rule states what is required, permitted or prohibited. Process covers how to request, who approves and what happens if. Questions says who to ask. The skill tells Claude to avoid "heretofore," "notwithstanding" and nested exceptions, and gives its reason directly: "This is a handbook policy, not a contract."